During stocktake, a hardware wholesaler wants its deployed reorder agent held for a few days, then resumed. The operations developer also wants a "go now" button and a history list, and was about to add an on/off flag to the company database.

Claude Managed Agents (beta) covers these controls with the deployments resource. Python and TypeScript offer six methods on `client.beta.deployments`: `create`, `update`, `pause`, `unpause`, `archive` and `run`.

```python
client.beta.deployments.pause(...)    # stocktake begins
client.beta.deployments.unpause(...)  # stocktake ends
client.beta.deployments.run(...)      # "go now" button
client.beta.deployment_runs.list(...) # history list
```

The history comes from a separate resource, `deployment_runs`, which has `list` and `retrieve` and is written `deploymentRuns` in TypeScript. The deployment methods include no `delete`. Go method names for both resources are not yet documented, so a Go team checks the SDK repository.